**Questions an AWS account owner asks before hosting an EFS bucket**

Enterprise Frontier Safeguards (EFS) on Claude Platform can keep data in an Amazon S3 bucket that the customer holds. The Terraform file `customer-bucket-setup.tf` creates that bucket. Anthropic's published copy is for reading only; the file to apply comes from the Claude Console.

*How is public access handled?* All four blocks are `true`: `block_public_acls`, `block_public_policy`, `ignore_public_acls` and `restrict_public_buckets`. Object ownership is `BucketOwnerEnforced`.

*What protects stored objects?* Versioning is enabled. Default encryption is `aws:kms`, using the KMS key that the file itself creates, with `bucket_key_enabled = true`. Ownership, public access, versioning and encryption each carry `prevent_destroy = true`.

*Are unencrypted connections accepted?* No. The bucket policy statement `RequireTls` denies `s3:*` to every principal when `aws:SecureTransport` is `false`.

*Does any AWS service get write access through the bucket policy?* `S3DeliversInventoryReports` lets `s3.amazonaws.com` call `s3:PutObject` under `inventory/` and `safeguards-data/inventory/`. The request must come from the same account and bucket and use the ACL `bucket-owner-full-control`.

*Who at Anthropic can reach retained data?* Five IAM roles cover it: ingest, read, maintenance, media-erasure and verify. Each is named `anthropic-efs-<role_digest>-<role>`, where `role_digest` is 20 characters derived from the organization id, any user profile ID and the bucket name. Only `anthropic-storage-broker-*` roles in Anthropic's AWS account and AWS organization can assume them, and the caller must send the matching `sts:ExternalId` and an `sts:SourceIdentity` that the role allows.

*Could the reading role alter anything?* Its policy, `anthropic-read`, has no write or delete action. It allows `s3:GetObject` and `s3:GetObjectVersion` on `slab/`, `media/`, `slab-manifest/` and the same folders under `safeguards-data/`. Listing (`s3:ListBucket`, `s3:ListBucketVersions`) is limited to those prefixes, and `kms:Decrypt` works only through S3.